A chief of staff has watched several new tools get a burst of attention and then sit unused. Before championing another, she asks how many colleagues are likely to keep opening it week after week.

Anthropic's case study on Dust, a shared workspace for building and managing AI agents, reports an average of 70% weekly active usage across Dust's customer organizations. It credits use cases like deep research, in which agents synthesize a report from many sources, and workflow orchestration with helping Dust spread across teams. The 70% is an average across customer organizations at the time of the case study, so any individual company's figure may differ.